A former employee asks his old company to delete all records about him, and an HR administrator is ready to start clearing files. The litigation support team asks her to pause. Beyond the exemptions common across regulations, the compliance-check skill in Anthropic's Legal Productivity Plugin names three organization-specific considerations to check before fulfilling such a data subject request. The first is a litigation hold: data subject to a legal hold cannot be deleted. The second is regulatory retention: financial records, employment records and other categories may have mandatory retention periods. The third is third-party rights: fulfilling the request might adversely affect the rights of others. She therefore checks for a hold, for retention periods on his employment records, and for effects on other people before deleting anything. The skill does not provide legal advice.